Switching off telemetry, error reporting, tracking or other nonessential traffic across a Claude for Teams or Claude for Enterprise organization doesn't trigger Claude Code's approval dialog, provided the server-managed `env` block uses a truthy value like `true` or `1`. Claude Code looks at the delivered value because a truthy one can do nothing except turn those things off. A non-empty value that isn't truthy does show the dialog, in sessions that ask users to approve delivered settings. The rule covers four variables: `DO_NOT_TRACK`, `DISABLE_TELEMETRY`, `DISABLE_ERROR_REPORTING` and `CLAUDE_CODE_DISABLE_NONESSENTIAL_TRAFFIC`.